**HIPAA status for memory stores on self-hosted sandboxes?**

*I'm filling in a feature matrix for Claude Platform. Does the HIPAA status differ between parts of Claude Managed Agents, say memory stores in self-hosted sandboxes? And which endpoints are covered?*

One entry covers everything: Claude Managed Agents (beta) is not eligible for HIPAA. That status applies to all Managed Agents sub-features, so memory stores in self-hosted sandboxes are not eligible either.

The data-handling status, for both HIPAA and zero data retention (ZDR), applies to these endpoints:

- `/v1/agents`
- `/v1/sessions`
- `/v1/environments`

Keep the two columns separate in your matrix. ZDR is also marked not eligible, but it has an exception for self-hosted Managed Agents under Legacy ZDR. The HIPAA status covers every sub-feature.